**How do I get `claude -p` to show output while Claude is still writing, instead of all at the end?**

Combine three flags. In Claude Code's non-interactive mode (`claude -p`), pass `--output-format stream-json` along with `--verbose` and `--include-partial-messages`, and you receive tokens as they're generated:

```bash
claude -p "Explain recursion" --output-format stream-json --verbose --include-partial-messages
```

What comes back is newline-delimited JSON rather than plain prose. Every line of output is a JSON object that represents one event, so your script reads the stream line by line and parses each line on its own. The other two output formats are `text`, the default plain-text output, and `json`, which returns structured JSON with the result, session ID and metadata.